**Company Profile: Quantium's Markets and Its Hiring Bottleneck**

Quantium designs, builds and deploys AI agents for a portfolio of large-scale enterprise clients. Headquartered in Australia, the AI and data analytics company has spent more than 23 years producing AI and data solutions for organizations in retail, consumer, financial services, government and health.

Justin Spratt, Quantium's Executive, AI Partnerships, told Anthropic in a Q&A that this history is the firm's entry point to AI consulting: "The data science work is what gets us into the room." Two decades of building data assets for banks, governments, retailers and health organizations meant that the data foundation, the customer relationships and the operational track record were already in place when AI emerged as a real category.

The pull, he said, came from more verticals than people assume. Retail and financial services were the expected ones. Mining was a meaningful growth area as well, because operational safety work at remote sites is checklist-heavy and investment-rich, the kind of work where he thought careful augmentation could make a difference.

What held Quantium back, in Spratt's account, was people. He named hiring as the bottleneck and said the firm was bringing roughly 100 new AI-skilled people into an organization of 1,200+ just to keep pace with the work in front of it.

That need fits his wider reading of the labor market. Traditional software engineering, he said, was yielding to AI-native engineering, his term for work in which engineers can spec, build and deploy agents in days. Demand for those engineers and for the consultants who pair with them was going up, not down. Quantium also believed that consulting firms and systems integrators still required significant skills uplift to build full agentic workloads.